Within Apple's Foundation Models framework, Claude works on the server side, whereas Apple's model works on the device. The role Claude takes in the framework is that of a server-side `LanguageModel`. Claude is added in that role by a new Swift package, which the claude.com changelog announced in beta on June 9, 2026.